**Which headers does a late MCP connection need?**

Attaching an MCP server through the MCP connector once a Claude conversation is running takes a pair of beta headers: either `mcp-client-2026-11-21` or `mcp-client-2026-09-15`, plus `inline-tools-2026-09-15` in both cases. The change is appended to the conversation, so the original `tools` stay as sent, which matters for models with preserved thinking. What gets appended is a `tool_addition` block that defines the server's `mcp_toolset`.